**I want a log line for every tool the agent calls in a Claude Managed Agents session. I'm listening for `agent.tool_use` in TypeScript, and my `run_tests` calls never show up. What am I missing?**

Tool calls arrive under three event types: `agent.tool_use`, `agent.mcp_tool_use` and `agent.custom_tool_use`. A custom tool such as `run_tests` uses the third. All three carry `evaluated_permission`, the permission outcome for that call, which is worth logging too. The custom event also gives you `event.name` and `event.input`:

```typescript
case "agent.custom_tool_use":
  console.log(`Custom tool call: ${event.name}`);
  console.log(`Input: ${JSON.stringify(event.input)}`);
  console.log(`Permission: ${event.evaluated_permission}`);
  break;
```

For a custom tool, `evaluated_permission` decides whether your client runs it, so check it before executing anything. A value of `"ask"` means the call is paused until you send a `user.tool_confirmation`.